**`AnthropicServiceException` versus `SseException` in Java**

`AnthropicServiceException`, in the `com.anthropic.errors` package of the Claude API Java SDK, catches every error response and also every error event that arrives in a stream. `SseException` catches the stream events and nothing else. To handle the two sources apart, write the `SseException` clause first. Connection failures, client timeouts and dropped streams belong to a third class, `AnthropicIoException`.

```java
try {
    // stream from the Claude API
} catch (SseException e) {
    // error event in the stream
} catch (AnthropicServiceException e) {
    // error response
}
```